A university student used crude language in a comment on anthropics/claude-code-playground, the GitHub repository where the Anthropic DevRel team shares Claude Code setups and demos. He then receives a private message from a community leader and fears he is being thrown out. What he received matches Correction, level 1 of the four Community Impact Guidelines in the repository's Code of Conduct. Correction applies to inappropriate language or other behavior deemed unprofessional or unwelcome in the community. Its consequence is a private, written warning from community leaders that gives clarity about the nature of the violation and explains why the behavior was inappropriate. The stated consequence for this level includes no ban. The warning itself is private, but the document adds that "A public apology may be requested."